**Filling in a feature inventory for our Claude integration. For the effort setting, which endpoint goes in the data handling column, and what do I put for retention?**

Write down `/v1/messages` with `effort`. That is the Messages API endpoint, used with the effort parameter, which controls how many tokens Claude spends on a response and is set as `output_config.effort` on the request.

For retention, the entry is "eligible for zero data retention (ZDR)", and it needs a qualifier beside it: restrictions apply to Covered Models. A plain "yes" would drop that exception, so record both parts. If your inventory has one row per model, check the ZDR restrictions for any model that is a Covered Model before you mark its row.